# How the `/matter-intake` skill opens a litigation matter: arrival and risk

The litigation-legal plugin in Anthropic's GitHub repository anthropics/claude-for-legal includes a skill called `/matter-intake`, which puts every new matter through the same ten-step set of questions. Identification comes first and the conflicts check second. Steps 3 to 10 then cover source, risk triage, materiality, outside counsel, internal owners, legal hold, key dates and initial posture, in that order.

Step 3 asks how the matter arrived. The answer is one of six values:

`demand-letter | complaint-served | subpoena | regulator-inquiry | internal-report | pre-suit-threat`

At this point the user is invited to attach the initiating document, such as the complaint, demand or subpoena, or to give its file path. The skill's stated reason is that the document "sharpens the intake."

Step 4 is risk triage, measured against the house calibration stored in the plugin's config file, `~/.claude/plugins/config/claude-for-legal/litigation-legal/CLAUDE.md`. Severity is rated high, medium or low using the severity bands in that file, and likelihood is rated on the same three-level scale using its likelihood bands. The two ratings are combined through the matrix into an overall risk rating, which has a fourth possible value: high, medium, low or critical. Triage also records a best-estimate range for damages exposure and any non-monetary exposure, such as an injunction, a consent decree, publicity or precedent.

A house calibration may be sparse. When the one in CLAUDE.md is thin, the skill instructs Claude not to fake precision. Claude is to rely on the user's gut judgment for the ratings and to note that the calibration behind them is thin.